Before pitching a small C-to-Rust port, a startup CTO wants real numbers on tokens, agents and elapsed time rather than a guess.

The run notes of Anthropic's Claude Code Migration Kit give figures for Run 3 on 2026-06-11, taken from session receipts. That run translated 7 files into 2,513 lines of Rust without letting the translators compile. Step 3, the translation stage, cost about 2.04M subagent tokens with 35 agents over about 21 minutes. The Step 4 fixers, working on the survey build's errors, cost about 0.51M tokens with 12 agents over about 3.5 minutes.

These numbers cover those two stages of one run. Run 3 reused the rulebook, inventory and dependency map from Steps 1–2, and all its subagents ran on the mid-tier model.